`client.completions.create()` was the method for the legacy Text Completions API in the `0.x` Anthropic Python SDK. Version 1 removed that API, together with the `anthropic.HUMAN_PROMPT` and `anthropic.AI_PROMPT` constants, which have no replacement. Code that used any of the three has to move to `client.messages.create()` when migrating to v1.

```python
# Before (0.x)
client.completions.create(...)

# After (v1)
client.messages.create(...)
```